**getChatClient(), getRecordingClient() and getLiveTranscriptionClient()**

`getChatClient()`, `getRecordingClient()` and `getLiveTranscriptionClient()` are accessor methods through which the Zoom Video SDK for Web exposes features. As described in the Zoom plugin's video-sdk/web skill, `getChatClient()` returns the ChatClient, used for sending and receiving messages. `getRecordingClient()` returns the RecordingClient for cloud recording, which is host only. `getLiveTranscriptionClient()` returns the LiveTranscriptionClient, used for live captions.